To get encryption running quickly, Lena picks her dog's name plus a year as the passphrase for the file where her testing tool keeps OAuth tokens. She reasons that strong encryption will make up for a short phrase.

For the encrypted secrets file of the MCP Inspector (v2), it will not. The Inspector stretches the key with scrypt, a key-derivation function, but it keeps the scrypt cost low because the derivation runs on each save. Anyone who holds the file can therefore guess passphrases offline, and quickly. A weak passphrase leaves the file unprotected once a copy gets out.

Protection for a leaked file depends on the key being high-entropy and not leaking with it. A generated key supplied through `MCP_INSPECTOR_SECRET_KEY_FILE` suits Lena better. Changing the key makes her existing file undecryptable, so she will need to delete it and re-enter the values.